**Q: I assumed that shell commands only get a safety check in Auto mode. I have Auto mode off in Cowork, yet Claude skipped a command. Why?**

That assumption is out of date for Claude for Government. Release 2026.12.16.1 changed Chat and Cowork to run a safety check on shell commands even when Auto mode is off, on Claude Desktop 19.28495.0 or later. When the check flags a command, Claude skips it. So on those versions of Claude Desktop, turning Auto mode off doesn't remove the check, and a flag from the check is a likely reason that your command didn't run.